**Why certificate authorities on a Claude Enterprise MCP tunnel need watching**

An MCP tunnel in Claude Enterprise carries traffic between Anthropic and a proxy in your network, which forwards requests to your MCP servers. Before Anthropic sends requests to that proxy, it validates the proxy's server certificate against the tunnel's certificate authority (CA). This validation is one of Anthropic's duties under the shared responsibility model. The list of CAs registered on a tunnel therefore decides which proxies Anthropic trusts, and an attacker who holds both a connect token and a setup token can add a CA of their own.

Two properties of the system make that list worth checking. First, a CA change is silent as far as your inbox goes: Anthropic does not email anyone when one happens, so spotting a CA that your organization didn't add is your job. Second, trust in a CA outlives the token used to add it. Revoking that token leaves the CA in place, and it remains trusted until an Owner revokes the CA itself.

A newly added CA shows up in two places. One is the tunnel's page in **Organization settings > Tunnels** (https://claude.ai/admin-settings/tunnels). The other is the Compliance API, provided it is turned on. Anthropic's content delivery network (CDN) delivers both of these records to you.

Anthropic's other two duties are restricting tunnel access so that only Anthropic can send requests, and sending Claude's requests only to tunnels your organization owns. Deciding whether a listed CA is one you meant to trust falls to your own team.